**Q: `forceHotReloadPrompt` on, running `claude -p`. Nobody's there to answer. What happens?**

The mod is refused. This option of Claude Code's `sec-default` plugin asks before mods in a session's dev-mods folder load. With nobody to answer (`claude -p`, no session bound yet, or the question rejected or dismissed), the refusal reads as follows, and nothing is kept:

```
nobody answered the question about it (forceHotReloadPrompt); <plugin> was not loaded
```

The plugin's `.catch` refuses the mod the same way when its hook fails. A start's first load can come before a session is bound; in that case the engine judges the plugin again once one is, and the person is then asked.